`_20260401`, the last part of the name `agent_toolset_20260401`, identifies a version of the prebuilt toolset in Claude Managed Agents. The toolset is a versioned, static resource. When the underlying tools change, a new toolset version is created rather than the existing one being altered, so a configuration naming a given version always gets a known set of tools.